**People say to give Claude a "format" and a "tone" when it makes a skill. What do those look like in practice?**

They are two parts of the description that Claude turns into a skill, which is a reusable package of your approach to a task.

Naming the format hands Claude the exact shape to fill in. For a weekly team update, that could be "Three sections, wins, blockers, and priorities, each with at most three bullets".

Setting the tone means saying who the output is for and how it should read, for example "direct and factual, written for a manager to skim". That phrase covers both the reader and the style. Round out the description by pasting one real example you were happy with.